**Missing types, flags and output fields after updating Anthropic tooling**

If `temperature` has vanished from an SDK type or an `ant` CLI flag, or an old Admin API field name no longer shows in CLI output, the installed release targets a newer Claude API version. Older SDKs and CLIs attached `2023-06-01` to each request; the new major versions attach `2026-10-21`, Amazon Bedrock and Google Cloud clients included (Bedrock offers that version only for Claude 4.7 and later models). The value travels in the `anthropic-version` header, and the version's breaking changes come with it.